**Q: Just checking my understanding of the daily-brief quickstart: the channel it posts into isn't also one it reads for news, correct?**

Correct, as the example preferences file is written. In the daily-brief quickstart from anthropics/claude-quickstarts, a scheduled Claude Managed Agents agent posts a brief to Slack, and the Destination part of `preferences.example.md` names a single channel to post to and tells the agent not to read from it:

```markdown
- Post to Slack channel `C0345678912` (#example-brief). Do not read it as a source.
- One post per weekday, titled "Daily brief, <weekday> <month> <day>".
```

The second line sets the frequency, one post per weekday, and the title pattern for each post. The channel ID and name are placeholders.